**What does the Zoom plugin's Contact Center Web preflight runbook cover, start to finish?**

The runbook, a checklist in the partner-built Zoom plugin in Anthropic's knowledge-work-plugins repository, has eight numbered parts. The first five confirm the setup: the integration surface (channel target and integration mode), the required credentials, the lifecycle order, event and state handling, and cleanup and upgrade posture. Part six is a set of quick probes that test whether the integration works. Part seven is a fast decision tree that maps failures to causes to check. Part eight, called source checkpoints, lists the official Zoom Contact Center web docs and the raw docs path in the repo.